**I assumed I could leave a server's question waiting in mcpdo, keep calling other tools on the same connection, and answer it tomorrow. Why are my calls being refused?**

That plan runs into two limits of the experimental `mcpdo` client. A parked elicitation, which is a mid-call question from an MCP server held on the `mcpdod` daemon, blocks its connection: until you answer it, other calls on that connection are refused, and a connection holds only one parked elicitation at a time. It also won't last until tomorrow, because it is cancelled after 10 minutes. If you don't want to answer the question, cancel it, which works for both form and URL mode:

```bash
mcpdo elicitation/respond <elicitationId> --cancel
```